# Troubleshooting Claude Code sign-in on Claude for Government

This entry covers the Claude Code command-line tool, currently in early access in Claude for Government, on a device that has the agency's managed settings.

## Claude Code closes as soon as the user signs in

This is what happens while the organization's **Claude Code** switch is off, and off is its default state. The switch sits under **Product availability** on the **Config** page. A tenant administrator or an organization owner turns it on.

Make sure the correct switch was changed. **Code in Claude Desktop** is a separate switch that enables Claude Code in Claude Desktop's **Code** tab, where sign-in goes through Claude Desktop. The **Claude Code** switch does not control that tab, although Code tab sessions do take the `env` block from the device's managed settings.

## Other prerequisites to verify

**Account.** The user signs in with the same account that the Claude for Government portal uses. Confirm that some routing rule covers this person and that the seat tier has one or more models enabled.

**Gateway address.** Inspect this required key, which names the address that the **Cloud gateway** sign-in screen connects to:

```json
"forceLoginGatewayUrl": "https://<claude-for-government-host>/gateway-api"
```

The placeholder should have been replaced by the domain the agency uses to access Claude for Government; compare it with the host in the Claude Desktop `bootstrapUrl`. An agency that reaches the service on a hostname of its own gets the address from its Anthropic representative.

**Network.** Check both connections separately. Claude Code needs HTTPS access to the gateway address on port 443, while the browser needs access to the same sign-in hosts that Claude Desktop requires.